Yusuf's filter attaches a header to approved requests, and he asks whether the sandboxed program could learn its value by using an HTTP method that echoes the request back. Anthropic's Sandbox Runtime (srt) closes that route. While the `filterRequest` callback is set, `TRACE` and `TRACK` requests are answered 405 before the callback is asked, both on plain HTTP and inside a terminated tunnel. The reason is that their response would echo a header the decision set back to the client. Refusals are recorded as violations.

What Yusuf sees for `TRACK` depends on the runtime. The HTTP parsers of Node and Bun 1.4 already answer it with 400 before the proxy sees it. Under Bun 1.3 the connection is closed without an answer.